`/recap` is the Claude Code command that generates a summary of the current session on demand, capped at 400 characters. It runs only when you ask for it yourself. If `/recap` arrives in a message relayed from a Slack, Teams, or project thread, Claude Code gives you a notice instead of a recap. The same notice appears when the command comes in a prompt that a cloud scheduled task sent.